# Worked example: visual output from Claude Code 2.1.311 inside tmux

Dana works in Ghostty, inside tmux, and wants an interactive chart that explains build times to her team. She also uses a mod that draws an `Image`. Three October 2026 changes touch her session.

**Page or document?** The Artifact tool can make an artifact page or a document. Version 2.1.311 (October 26, 2026) improved that choice: explainers and visual or interactive work go to artifact pages, and documents serve writing that people keep editing or pass around. Dana's interactive explainer fits the page category. Her quarterly write-up, which teammates will revise, would be a document.

**Are the labels readable?** Her bars are colored and carry labels inside them. Version 2.1.309 (October 22, 2026) updated the bundled dataviz skill to say whether such a label should be white or near-black. The skill also began accepting APCA as a measure of text contrast, and its palette validator scripts gained a function for it:

```
apca(text, background)
```

APCA did not replace the older measure everywhere. Where AA conformance is required, the skill keeps WCAG 2 ratios.

**Why did her mod once show words instead of a picture?** Inside tmux, a mod's `Image` used to display only its `alt` text. Version 2.1.310 (October 23, 2026) made it draw there, provided tmux has both `allow-passthrough` and `focus-events` on. The improvement covered kitty, Ghostty, and iTerm2 3.5+ with fullscreen rendering. Ghostty is on that list, so if Dana still sees `alt` text, those two tmux options are the first things to check.